**Q: Estimating costs for a nightly job that has Claude look things up through a remote MCP server. Are MCP tool calls even allowed in batches, and do they carry their own price there?**

They are allowed. Requests that you submit through the Message Batches API can include `mcp_servers`, the parameter of Claude's MCP connector (a beta feature that reaches remote Model Context Protocol servers without a separate MCP client). As for cost, MCP tool calls made through the Batches API are priced the same as MCP tool calls in regular Messages API requests.

One organization setting can block the job. If an admin has turned off **Allow access to the MCP connector** in the Claude Console, each batch request that includes `mcp_servers` gets an `errored` result.